**Common questions about reminding an executor to use the advisor tool**

The advisor tool is a beta Messages API feature (header `advisor-tool-2026-03-01`) in which a faster executor model consults a higher-intelligence advisor model mid-generation for a plan or a course correction.

*My Haiku executor starts working without asking the advisor. What can I do?*
Send a mid-conversation nudge. When the first assistant turn contains no advisor call, add a short reminder as another user message before the second assistant turn.

*Will the executor actually respond to the reminder?*
Usually, and right away. When Anthropic tested a nudge at turn 2, 98 percent of nudged attempts on Claude Haiku 4.5 and 74 percent on Sonnet called the advisor immediately.

*Does a higher call rate mean better results?*
Not for every executor. Anthropic's tests showed task pass rates rising by roughly 7 percentage points on Claude Haiku 4.5. On Sonnet, pass rates showed no measurable change even though most nudged attempts made the call, so a Sonnet nudge should be timed with care.

*Should an Opus executor get the same reminder?*
No. Pass rates on Opus executors fell slightly under the nudge, so leave it out for them.

*My system prompt says to "reserve the advisor for genuine uncertainty." Can I add the nudge on top?*
Skip the nudge entirely in that case. The system prompt asks the executor to hold back while the reminder asks it to call, and the two instructions conflict.